The same-population rule governs how an eval is split into train and test sets for a hillclimb, the round-by-round improvement of a Claude API prompt or configuration. Cases are assigned at random, stratified by `tags[0]` (each case's first tag), and baseline scores are never used to choose them. The rule includes a check at baseline: the train mean and the test mean should agree within noise. When they don't, the split is re-drawn before round 1.